**Decision guide: does Datadog Agent Observability fit your organization?**

Datadog Agent Observability is a product for monitoring AI agents, listed on the Claude Marketplace. Four questions connect Datadog's description of it to an organization's situation.

**What do your teams need to monitor?** Datadog's listing calls the company's offering an autonomous observability and security platform. Engineering and security teams use it to keep applications, infrastructure, agents and models under watch in one place. That scope is relevant if agents are only one part of what you run.

**Where does your telemetry live today?** Telemetry is the data a system emits about itself. With Datadog Agent Observability, everything runs in the customer's Datadog environment, the place that already holds their metrics, traces, logs and other telemetry.

**Do your AI builders and operations staff share a platform?** Datadog says the product keeps AI systems reliable without adding another silo, meaning a separate tool cut off from the rest. It does so by bringing the people who build AI into the platform that SRE (site reliability engineering) and DevOps teams already use. This claim bears most directly on organizations whose SRE and DevOps teams work in Datadog.

**Do you have an Anthropic commitment?** The product can be bought through the Claude Marketplace. If your organization has an existing Anthropic commitment, that commitment can be applied to Datadog Agent Observability. For working out the right path, the listing directs buyers to contact the team.